A consultant is preparing a briefing for a client whose developers use one tool to write code, another to release it and a third to check it for security flaws. The client asks for an example of a vendor that applies AI across all three kinds of work. GitLab fits the request. Anthropic's customer story on GitLab describes it as the most comprehensive DevSecOps platform, one that covers software development, deployment and security and helps companies manage the entire software development lifecycle. GitLab uses Claude, Anthropic's family of AI models, to drive AI-powered features across that platform. According to the story, GitLab delivers these AI solutions while maintaining the stability and security that its customers demand. The consultant can cite the example, noting that "most comprehensive" is the story's own description.